**Q: Windows user here. Can I just enable Claude Code's Bash sandbox like my colleagues on macOS do?**

Not on native Windows, because Claude Code's sandboxed Bash tool does not support it. You have two routes on a Windows host: use a container or virtual machine, or run the Bash sandbox inside WSL2, where it takes low setup effort and needs no Docker.

The routes cover different things. The Bash sandbox in WSL2 isolates Bash, PowerShell, and Monitor tool commands and their child processes, but not file tools, MCP servers, or hooks. A container or VM encloses the whole Claude Code process. Dev containers and custom containers require Docker, while a VM does not but takes high setup effort.